**Briefing: the 2029E figures in the initiating-coverage financial model**

**Subject.** The Excel model built in Task 2 of the initiating-coverage skill, from the equity-research plugin in Anthropic's anthropics/financial-services GitHub repository. In its templates, 2029E is the last estimated year, and two tabs single it out: DCF Inputs (DCF is discounted cash flow) and Scenarios.

**On the DCF Inputs tab.** The final projection year supplies the terminal year metrics, of which there are four: revenue, EBITDA, EBIT and unlevered FCF. EBIT is earnings before interest and taxes, EBITDA is that figure before depreciation and amortization as well, and FCF is free cash flow. The tab reaches unlevered FCF by moving from EBIT and the tax rate to NOPAT (net operating profit after tax), adding depreciation and amortization, and deducting both capital expenditures (CapEx) and the change in net working capital.

**On the Scenarios tab, as assumptions.** Gross margin and EBITDA margin for 2029E are set for each of the Bull, Base and Bear cases. Beside them are Revenue CAGR (compound annual growth rate) for 2025-2029 and CapEx as a % of revenue, and other key assumptions can be added.

**On the Scenarios tab, as outputs.** Each case reports seven 2029E metrics: revenue, EBITDA, EBITDA margin, net income, earnings per share (EPS), FCF and FCF margin. An eighth row gives cumulative FCF for 2025-2029. Revenue, EBITDA, net income and FCF are stated in $M.

**Overlap.** Revenue and EBITDA for 2029E appear on both tabs. EBIT is a terminal year metric with no row in the scenario output template, while net income and EPS appear in the scenario output template and not among the terminal year metrics.